**Q: I tried to install Claude for Google Docs and got "This application is not allowed by your administrator." Do I need a higher Claude plan?**

Changing your Claude plan won't clear this error, because it comes from a Google setting. Your Google Workspace organization blocks Marketplace apps that are not allowlisted, meaning not approved by an admin, and Claude for Google Workspace isn't approved yet.

Ask your Google Workspace admin to either allowlist Claude or admin-install it. A greyed-out install button has the same remedy. Whether you can install for yourself depends on the admin's Marketplace settings, not on your Claude plan. Separately, the extension is in beta for Pro, Max, Ultra, Team, and Enterprise plans, and it works in Google Docs, Sheets, and Slides.